A quality assurance supervisor leads a team that checks documents before they go out. Leadership wants the checks done faster, and he fears that speed will mean drifting away from the team's written standards.

Wisedocs offers a reported case where both held. The company built a document quality check agent on Claude Managed Agents and uses outcomes to grade each review against its internal guidelines. Outcomes is the feature in which a developer writes a rubric describing success, a separate grader evaluates the agent's output against it, and the agent takes another pass when something isn't right. According to Anthropic's May 19, 2026 announcement, Wisedocs' reviews ran 50% faster while staying aligned with the team's standards. A supervisor following that model would use his team's guidelines as the criteria against which each review is graded.